Claude Platform's MCP tunnels let MCP requests from Anthropic reach MCP servers that live in your private network. The requests ride on a connection that your own network opens outward, so no inbound port is involved. The feature is in research preview, and you try it by requesting access at https://claude.com/form/mcp-tunnels. Claude Enterprise also has MCP tunnels, and those are documented separately from the Claude Platform ones.